A property management firm's error handler looks for a cause code whenever labeling a Claude project by building fails. Lately it logs "unknown": the responses have status `400` or `403` but no `details` object.

With the Admin API for project tags (beta, header `ce-project-tags-2026-10-09`), such errors are diagnosed from the status. A `400` with no error code has three possible causes:

- The body or a query parameter is malformed.
- The request breaks the limit on tag keys in a request, or the limit on tags on a project.
- An ID lacks a prefix that the endpoint expects. The ID in a classic project's URL is one example, so an ID copied from the browser deserves suspicion.

A `403` with no error code has a different explanation: the Admin API key lacks the scope that the request needs. The developer should resend the request with a key that has that scope.